**Q: Is there any way to let a website I open inside Claude Desktop talk to something on my own network?**

Yes. Claude Desktop, the desktop app for Claude, has a built-in browser, and that browser now lets you allow a site to reach your local network. The reach covers apps running on your computer and devices on your network. Permission is handled site by site through a setting called Local network access, so each site has its own setting. You find it in the built-in browser's menu. The browser asks for your decision the first time an HTTPS site tries to make such a connection.